Every Friday, an engineering operations analyst named Priya pastes together a spreadsheet on Claude Code: who used it, what shipped, and who contributed most. Her company is on Claude for Enterprise.

The Claude Code analytics dashboard for Team and Enterprise plans, at claude.ai/analytics/claude-code, already holds those pieces, and Admins and Owners can view it. It has four parts. Usage metrics cover lines of code accepted, suggestion accept rate, daily active users and sessions. Contribution metrics show pull requests and lines of code shipped with Claude Code assistance; they are in public beta and rely on the GitHub integration. The leaderboard lists top contributors by pull requests or by lines of code. Data export downloads contribution data as a CSV file for custom reporting, so Priya can feed her own spreadsheet from that file.